Breadth pass is the term, in eval hill-climbing on a Claude-powered app, for a single round that drafts minimal coverage for each uncovered dimension in parallel and then applies every draft together. It suits one particular picture. After the remaining eval failures have been sorted by root cause, roughly a dozen dimensions each account for two or fewer failures, and the artifact being tuned has no coverage for any of them. The pass is one-shot: all the drafts go in at once in that round.